**Archive versus delete: two ways to retire a Claude Managed Agents environment**

An environment in Claude Managed Agents (beta) is a saved object that sessions reference. The API has two operations for taking one out of service, and they differ in request shape and in effect.

**Archiving** is ArchiveEnvironment, `POST /v1/environments/{environment_id}/archive`. The environment becomes read-only. Sessions that already use it continue, and new sessions can no longer reference it. That combination suits a team that wants to stop new work from landing on an old environment while letting current sessions run on. The move is permanent: archived is the terminal state and the API has no unarchive, so archiving is the wrong tool for a temporary freeze.

**Deleting** is DeleteEnvironment, `DELETE /v1/environments/{environment_id}`. It responds with HTTP 204, and raw HTTP clients should be written to expect that status.

```bash
curl -i -X DELETE "$BASE_URL/v1/environments/$ENVIRONMENT_ID" \
  -H "x-api-key: $API_KEY" \
  -H "anthropic-version: 2026-10-21" \
  -H "anthropic-beta: managed-agents-2026-04-01"
```

Here `$BASE_URL` holds the API's base address. The SDKs add the beta header automatically for environment calls.

| | Archive | Delete |
| --- | --- | --- |
| HTTP method | `POST` | `DELETE` |
| Python / TypeScript | `client.beta.environments.archive` | `client.beta.environments.delete` |
| Go | `client.Beta.Environments.Archive` | `client.Beta.Environments.Delete` |

The rest of the lifecycle lives in the same namespaces. Python and TypeScript have `create`, `retrieve`, `update` and `list` on `client.beta.environments`, and Go has `New`, `Get`, `Update` and `List` on `client.Beta.Environments`. None of these methods brings an archived environment back to a writable state.